Count the cases that exhibit a failure, add up what it costs them on the target metric, and the total is the most that repairing it could recover. An analyzer subagent studying train transcripts of a Claude-powered app reports both figures with its proposal during eval hill-climbing. It then compares the cost with the noise floor, the amount scores move by chance. When a perfect repair would still sit inside that floor, it reports this and offers no patch. The figure it has computed is the ceiling on the fix.